A consultant inherits a spreadsheet where every risk is marked "medium", because the previous reviewer guessed whenever deployment details were missing. He wants a first draft that admits gaps. The Claude Cookbook's vulnerability detection agent (April 22, 2026; Claude Agent SDK, Python) asks for that in its bootstrap prompt, which tells the agent to be explicit about what it could not determine from the code.

The sample run with `claude-opus-4-7` showed the effect on threat T6 in the practice file `canary.c`. The program opens the path in `argv[1]` without canonicalization or an allow-list, so it accepts any readable path, including symlinks and device nodes. With only the code to go on, the draft rated the likelihood as unknown, because it depends on the privilege of whoever invokes the program. The recipe then feeds the application owner's answers into a second, interview turn that updates likelihood and impact.